**Q: If I have mailchimp-campaign-drafts write my newsletter, it sends it out through Mailchimp too, yes?**

No. The `mailchimp-campaign-drafts` skill in the Mailchimp Skills – Automations.app plugin writes drafts only, and its Claude marketplace listing ends with the words "Does not send." It drafts Mailchimp newsletters, launch emails and promotional emails. A draft includes a subject line, preview text and the body, along with a send-ready review checklist. For your newsletter, the skill's work finishes with those pieces, and sending the email remains a separate step outside the skill.